**An older agent that can no longer start or continue sessions**

Session creation fails for one particular agent in Claude Managed Agents, and its open sessions also decline new turns, although nobody edited the agent. A cause to check is the workspace's geography policy. If the geography pinned in the agent's `model.inference_geo` was permitted when the agent was saved but has since been removed, the pin gets no exemption for having existed first; workspaces depend on pins for compliance, so none is grandfathered. The setting to inspect is the workspace's `allowed_inference_geos`.